**Configuring Claude Tag per channel**

Claude Tag, in beta on the Team and Enterprise plans, needs fresh configuration for each Slack channel that gets it. The reason is that it is channel-scoped: its access is attached to the channel. It inherits little from the per-member setup, and grants made earlier to individual members cannot cover it. Two things do still apply to Claude Tag, namely the model access settings and the role capability.